**When something goes wrong in purchasing or on the production side, I spend ages working out which customer orders get hit. Can Claude help with that in Infor M3?**

That is the use case the Infor plugin advertises. Its listing on the Claude marketplace says that, starting with Infor M3, Claude can trace how a purchasing or production issue affects customer orders and other dependent orders. The work continues past the analysis: according to the listing, the next step is taking corrective action in the system itself. The sequence it describes therefore has two stages, first following a problem through to the orders that depend on it, then making a correction in M3. The listing says that this takes place within your own Infor permissions.